# Why enablement comes before key creation

Both credential types of the Claude Compliance API depend on the API being enabled first, and skipping that step shows up differently in each product.

In the Claude Console, the dependency is recorded in the key. A Console Admin API key (`sk-ant-admin01-...`) receives its Compliance API scopes at the moment an organization admin creates it, and nothing is added afterward. Two conditions are checked:

- If the Compliance API is on for the organization, the key reaches the Activity Feed with `read:compliance_activities`.
- If the Safety Cases API is available to the organization, the key reaches Safety Cases and Safety Notices.

Consider a standalone Claude Console organization whose admin made a key in March and turned on the **Compliance API** toggle in June. The March key does not reach the Activity Feed. A key created after the toggle was turned on does.

Good timing does not lift the ceiling on this key type. When a Compliance API endpoint needs a scope beyond the Activity Feed, Safety Cases, and Safety Notices, a Console Admin API key gets 403 Forbidden in response.

In claude.ai, where Claude Enterprise organizations create Compliance Access Keys, the dependency appears in the interface. The **API** page under **Organization settings** may be missing, or the compliance scopes may be unavailable while creating a key. An organization without the Compliance API enabled is one of two possible causes. The other is a role that cannot create Compliance Access Keys, a task for the primary owner or an organization owner.